**We have two places that call the Claude API: developer laptops and a CI pipeline. Should both authenticate the same way?**

No, the recommendation differs by environment. On the laptops, which count as local development, have each developer sign in with the `ant` CLI, the command-line tool for Claude Platform:

```bash
ant auth login
```

The pipeline is another case. Code that runs in CI, or on a server that has an identity provider, should be set up with Workload Identity Federation instead of a CLI sign-in. If you later deploy the same application to a server with an identity provider, that server follows the CI advice. Other authentication methods exist too, including API keys.